# Which control limits what in Claude Tag

Several settings around Claude Tag sound alike but govern different things, and an administrator needs to tell them apart.

The first pair sits on opposite sides of one boundary. An **IP allowlist on a service** belongs to your team: they configure it on the service itself, and it decides which networks may reach that service. **Allowed websites** is set on the connection in Claude, and it decides which hosts a credential may be sent to.

The service's allowlist is a coarse filter. In an Anthropic-hosted environment, Claude's requests leave from outbound addresses that many Anthropic services share, and no per-organization addresses are offered. Admitting those addresses admits Anthropic's infrastructure generally. The finer question of which of your systems Claude can call is answered by the credential's allowed websites.

GitHub follows a separate rule. There, the repositories granted to a Claude Tag channel define Claude's reach, in place of allowed websites. One exception applies: git may still be able to clone public repositories that were never granted.

A third group of controls belongs to the Claude organization itself. On the Enterprise plan, an organization can have its own IP allowlist and tenant restrictions. This organization-level IP allowlist is a different thing from the allowlist on one of your services, and neither it nor tenant restrictions cover the messages people send Claude in Slack.